A developer at a furniture retailer is adding a step that sorts incoming customer emails into returns, delivery questions and complaints. Her manager asks one thing before approving the work: is the model she picked current, or is she building on something already on its way out?

She chose Claude Haiku 5.5, whose Claude API model ID is `claude-haiku-5-5`. Its lifecycle status is Active (latest), and Anthropic released it on October 7, 2026. It also suits the job, because it is built for high-volume, latency-sensitive work such as classification, routing and extraction.

She can report that status and release date to her manager directly. To check again later, she can read the Model deprecations page in the Claude Platform documentation, which lists lifecycle status and retirement commitments for every Claude model.